Having spent the morning tracking down a login bug, a backend developer at a fitness app company now needs to build a new API endpoint. He wants a clean start without losing his project setup. In Claude Code, the `/clear` command does this. It resets the context window and removes the accumulated history, while the CLAUDE.md configuration, the file of project context loaded into every conversation, stays in place.

```
/clear
```

Anthropic's CLAUDE.md guide of November 25, 2025 recommends running it between distinct tasks and uses this very switch as its example: once authentication debugging is finished, those details no longer matter and distract from the endpoint work. The guide compares the command to closing one work session and opening another.